A solo founder has built a writing assistant on Claude and has one free hour this week. Before spending it on a conference talk about a much larger company, she wants to know what it covers and whether any of it would carry over to her own app.

The talk is the Code with Claude session with GitHub CPO Mario Rodriguez and Anthropic's Brad Abrams, about how GitHub's Copilot team raises quality and lowers costs at scale. Its techniques range from caching and evaluation to the Advisor strategy, which Anthropic's session page calls new. On the question of transfer, the page presents the session as useful beyond GitHub: "Walk away with patterns you can apply to your own Claude-powered product." A recording is linked from the session page on claude.com.